Only three of ten questions passed when Bram tested the tools he wrote for a logistics firm's shipment records. The server connected without trouble, yet the model kept giving wrong answers.

The evaluation guide of the mcp-builder skill, in Anthropic's anthropics/skills repository, calls this low accuracy. When many evaluations of an MCP server fail, it advises five things:

- Review the agent's feedback for each task.
- Check that tool descriptions are clear and comprehensive.
- Verify that input parameters are well documented.
- Consider whether tools return too much or too little data.
- Ensure error messages are actionable.

The feedback is in the per-task results of the report that `evaluation.py` generates. The other four checks concern the server itself. The guide judges a server by how well it enables a model that has no other context and access only to the MCP servers.